Code that reads Claude batch results shouldn't treat every message as a finished answer, because a turn can end before its work is done. Such a turn can be carried on by sending the assistant's paused content back in a new request, synchronously or through the Message Batches API again. If the original request had the beta Resumable Messages feature enabled, the continuation belongs in a later batch instead. The marker to look for is `stop_reason: "pause_turn"`.